While writing test fixtures for a moving company's quote builder, a developer copies type names from an older part of the codebase and finds one result type for creating an instruction folder and another for fetching it. She wants to know which names new code should use.

It depends on which shape of Claude's Skills API the requests get. The `skills-2025-10-02` beta defined a response type for every operation, for example `CreateSkillResponse` and `GetSkillResponse`. The current API, used when that header is absent, has four types: `Skill`, `SkillVersion`, `DeletedSkill` and `DeletedSkillVersion`.

New fixtures for header-free requests should therefore be built on those four. Parts of the service that still send the header keep receiving beta shapes, so their per-operation types stay correct until the header is removed. In the Python SDK, calling `client.skills` in place of `client.beta.skills` makes that move.